A contributor reading the log-handling code of a sandbox project asks why it parses terse log lines and whether that is meant to last. The project is the openshell-policy reference in Anthropic's claude-quickstarts repository, which runs Claude Managed Agents tools in NVIDIA OpenShell sandboxes.

The reason lies in OpenShell 0.1.2's docker driver. The supervisor container cannot create `/var/log/openshell-ocsf.*.log` on its read-only root, so the `ocsf_json_enabled` setting, meant to produce OCSF JSON logs, leaves nothing on disk. The audit collector reads the gateway's stream instead.

ARCHITECTURE.md does not treat that as final. Its open point "Upstream OCSF export" says that once OpenShell writes OCSF JSON somewhere the supervisor can write, or exports it, that output should be preferred to parsing shorthand.